**Q: Every OIDC provider I've used hands out RS256 tokens. Is Sign in with Claude the same, so I can load an RS256 verifier and move on?**

Not by default. With Sign in with Claude (in beta), Anthropic signs every ID token so that your app can confirm the token is real, and it supports two signature algorithms: ES256 and RS256. An app gets ES256 from the start and keeps getting it until someone switches that app to RS256 in the Claude Console. If nobody on your team has made that change, your ID tokens are signed with ES256, so a verifier that handles only RS256 is the wrong fit. Either verify ES256 on your side or switch the app to RS256.